**CLAUDE.md and REVIEW.md in Code Review for Claude Code**

CLAUDE.md and REVIEW.md are the two repository files that Code Review for Claude Code reads to guide what it flags. Code Review, available on Team and Enterprise plans, analyzes GitHub pull requests and posts its findings as inline comments. By default it checks correctness, meaning bugs that would break production. Both files are additive: their guidance is applied on top of those default correctness checks.